"Which setting makes Claude split a job among helpers for the rest of the chat?" asks the lead of a game-localization studio, who has a ticket open to flip that flag.

No such flag exists. An orchestration mode, a session-level switch for default fan-out to parallel subagents, is not a Claude API parameter. The developer assembles it from three documented pieces:

1. An effort level, such as `xhigh`, on the requests.
2. A mode reminder, delivered as a mid-conversation system message, telling the model that the mode is active. This needs a model and platform that support such messages.
3. Standing consent in the orchestration tool's description, which says to author and run a workflow for every substantive task while the mode is on, without asking first.

The ticket becomes three small tasks in the studio's own code.